# Anatomy of a check from the self-hosted Agent Proxy

The self-hosted Agent Proxy runs in your network and carries the requests of Claude Code sessions. Before it forwards anything from an HTTP or HTTPS request, it sends Anthropic a *check*, which is a description of that request. The proxy decrypts HTTPS connections on any port. Connections to the Anthropic API can work differently, so the four parts below describe a check on one ordinary request.

**Request details.** Method, scheme, host, port, path, and content length are included, among other details. A random request ID and the features the proxy supports travel with them.

**Query string and header values.** By default, the full query string goes into the check, along with every header the proxy doesn't remove and that header's value. Cookies are included, and so are API keys sent in headers other than `Authorization`.

**Names of removed headers.** For the session's `Authorization` header, and for any header you configure the proxy to strip, Anthropic receives the name without the value.

**The session's credential.** Anthropic issues the session a credential, which the session presents to the proxy as `Proxy-Authorization`. The proxy removes that header and places the credential in a separate field of each check. If the credential works only through the proxy, the field holds the Anthropic token that the proxy keeps for it.

Today, a check contains neither the request body nor the response body. Bodies pass directly between the proxy and the host, except in GitHub traffic that the proxy relays to Anthropic. The host also matters. A request to one of Anthropic's hosts, such as one allowed by default, reaches Anthropic or the provider that serves the site with its body. A third-party provider serves `code.claude.com/docs` and `claude.com/docs`, for example.